**What `read_only` means on a Claude Tag domain entry**

`read_only` is `true` on a domain entry, a Bundle rule that allows or blocks requests, when the entry has a setting that the Claude Tag API can't set. Settings of this kind include the following:

* A condition, which appears in `match.condition`
* The entry's own priority, which changes its place in the order of precedence
* An approval requirement

The Claude Tag API is a beta for Claude Enterprise organizations only.